**Q: I've built against plenty of REST APIs, so I'd guess that archiving a session thread in Managed Agents on Amazon Bedrock means sending a PATCH to the thread's own URL. Is that how it works?**

No. In Anthropic's beta Managed Agents API for Amazon Bedrock, archiving has its own endpoint, Archive Session Thread, which uses POST and adds an `archive` segment after the thread ID:

```
POST /anthropic/v1/sessions/{session_id}/threads/{thread_id}/archive
```

Supply the session's ID as `{session_id}` and the ID of the thread to archive as `{thread_id}`. Note the method as well as the path: the endpoints for listing threads, getting a thread, listing a thread's events and streaming them are GET requests, while Archive Session Thread is a POST.